An admin who notices a **Beta** badge on an MCP tunnel's page in Claude Enterprise hasn't yet learned which migration to perform. What settles it is other text on the same page: a banner reading "This is a beta tunnel" means replacement, while "Use connect tokens for this tunnel" or a **Beta token** leads to one of the upgrade procedures. For any of these three signs, the work starts with the checks for upgrading from research preview.